**Q: We plan to move past OpenShell 0.1.2 and regenerate the client. In the openshell-policy quickstart, do new endpoint fields get checked by the proof automatically?**

They do not. In this claude-quickstarts reference, `convert.py` handles every field of OpenShell 0.1.2's endpoint message by name. If a message contains a field that the vendored proto does not define, as a newer gateway would send, `convert.py` refuses it. Regenerating the client removes that protection for the new field: it is now defined, but it is still dropped before the proof that the policy stays inside the ceiling, the signed limit on the agent's network access. The architecture document therefore says to re-read `convert.py` whenever you update `third_party/openshell/proto`.